**Q: Claude Code refused my API provider because of company policy. Where do I start on fixing it?**

Start with the error message, which carries instructions for both users and administrators. The refusal comes from the `allowedProviders` list in your organization's managed settings: either the session's provider isn't listed, or its endpoint isn't pinned the way the entry requires.

If you're a user, follow the steps listed after `To continue:`. If you administer the managed settings, read the lines that start with `Admins:`. Those lines name the `allowedProviders` entry to add or the value to pin so that the session's provider and endpoint are accepted.